Positions 32-37 of a message are italicized by passing 32 and 38, and positions 14-17 are bolded by passing 14 and 18, in the Zoom plugin's Windows Meeting SDK chat example (anthropics/knowledge-work-plugins). Counting starts at 0 according to the code comments, so the second number sits one beyond the final character to style. Formatting is applied once the text has been set with `SetContent` and before `Build()` creates the message. The range-based calls are `SetBold` and `SetItalic` on the `IChatMsgInfoBuilder`.

```cpp
builder->SetContent(content);
builder->SetBold(14, 18);
builder->SetItalic(32, 38);
IChatMsgInfo* msgInfo = builder->Build();
```